A backend developer hears that his team is adopting Anthropic's tooling for pull requests (PRs, the proposed code changes that wait to be merged) and asks which part does what between opening a PR and merging it. The product is Claude Ship, and Anthropic's December 17, 2026 article "The path to an AI-native SDLC" shows three parts with separate jobs.

Code Review finds issues on the PR. PR Steward, in beta, pushes fixes. Claude Approvals, also in beta, approves under team policy until the PR is ready to merge. So a finding on the developer's PR comes from Code Review, a pushed fix comes from PR Steward, and an approval from Claude Approvals follows the policy that his own team has set. Claude Ship needs GitHub repositories and a Claude Team or Enterprise plan.